A background Claude Code task on Anil's build server is waiting for permission to reach a network host. He typed "yes, go ahead" into the quick preview, yet the task is still blocked on the same prompt.

That preview is the peek panel of agent view, the research-preview screen opened with `claude agents`, and a reply there answers questions but not dialogs. Replying doesn't answer a permission prompt or another dialog, such as a sandbox prompt to allow a network host or an MCP server's request for input.

To respond, Anil needs to attach, which replaces agent view with the full interactive session. With the peek panel's reply input empty, he presses `→` and answers the dialog in the session. Pressing `←` on an empty prompt afterward returns him to agent view.